A veterinary clinic network ships a Claude plugin that helps staff draft appointment notes. Friday's build broke one command, and the on-call developer is about to rebuild last week's tag and upload it again as a new release.

No rebuild is needed. In the Plugins API, available to Claude Enterprise organizations only, the served version is the version that members receive, and one request changes it in either direction. Send an earlier version's ID to roll back:

```
POST /v1/organizations/plugins/{plugin_id}

{"served_version_id": "<the earlier version's ID>"}
```

When the fixed build is uploaded and its scan allows it, the same request with the new version's ID promotes it. Version IDs carry the prefix `pluginver_`. The call needs an Enterprise Admin API key with the `write:plugins` scope. Setting `served_version_id` also pins the plugin, and a plugin cannot be unpinned, so each later build you want served must be promoted.